# Status Update and Postmortem: Two Templates Compared

The incident-response skill, part of the Engineering plugin in Anthropic's anthropics/knowledge-work-plugins repository, defines two output templates in Markdown. The status update reports on an incident in progress, and the postmortem is written after resolution.

| | Status update | Postmortem |
|---|---|---|
| Title line | `## Incident Update: [Title]` | `## Postmortem: [Incident Title]` |
| Header fields | Severity (SEV1-4), status, impact, last-updated timestamp | Date, duration, severity, authors, status |
| Status value | Investigating, Identified, Monitoring or Resolved | Draft |
| First section | Current Status | Summary, 2-3 sentences in plain language |
| Impact | One header line on who or what is affected | Its own section: users affected, duration, business impact if quantifiable |
| Timeline column | Time | Time (UTC) |
| Forward-looking part | Next Steps, with ETA | Action Items |

The status update is the shorter document. It has four sections: Current Status, Actions Taken, Next Steps and a Timeline table of times and events.

The postmortem has nine sections: Summary, Impact, Timeline, Root Cause, 5 Whys, What Went Well, What Went Poorly, Action Items and Lessons Learned. Causal analysis has dedicated sections only in this template. Its 5 Whys section begins by asking why the symptom happened and then asks why of each cause in turn, with the fifth question reaching the root cause.

Future work is also recorded differently. The status update lists what happens next with an ETA. The postmortem puts each action in a table row with an owner, a priority of P0, P1 or P2, and a due date.